Two pieces of information have to travel together when a Claude Messages API request uses the beta MCP connector to reach tools on a remote MCP server. One tells Anthropic how to connect, with an authorization token that may be left out:

```json
[{"type": "url", "url": "<server URL>", "name": "<server-name>", "authorization_token": "<optional>"}]
```

The other is a tool entry that points at that server by its name:

```json
{"type": "mcp_toolset", "mcp_server_name": "<server-name>"}
```

The first array is the value of `mcp_servers`. The second object, the `mcp_toolset` entry, goes in `tools`, and the request needs both parameters.